Hana is building a chatbot in a Claude Code cloud session and wants to switch off outbound traffic. She asks whether Claude itself will stop working, and whether her test script that calls Claude will still run.

Claude Code keeps working: its own requests reach the Anthropic API even when the cloud environment's network access level is **None**. Calls her code makes to the Anthropic API also bypass the session's network allowlist, except certain blocked calls.

That exception matters for her script. Starting the week of December 14, 2026, some Claude API calls made with another organization's credential fail in Anthropic-hosted sessions at **None** or **Limited**. Her Claude Console API keys count as another organization's, because sessions run in her claude.ai organization. Blocked calls include Messages, Files, and Managed Agents requests and scheduled task triggers, and from January 13, 2027 UTC also Admin, Analytics, and Compliance API requests.